**My MCP tunnel is down and the first scary thing in the cloudflared log is about the UDP receive buffer being too small. Do I need to tune that before anything will connect?**

No. In a Claude Platform MCP tunnel stack (research preview), cloudflared's warnings about UDP receive buffer sizes are a QUIC tuning hint. They are not errors, so keep looking for the real cause.

Two causes are common when the tunnel won't connect. One is the `TUNNEL_TOKEN`, which may be missing, expired or copied incorrectly. The other is a firewall that blocks outbound TCP/UDP on port 7844 to the tunnel edge. Check both of those first.